**The `Missing environment variables` warning in `claude mcp list`**

`claude mcp list` is the Claude Code command that tries to connect to every MCP server and shows each one's status. It also warns you when the project's shared `.mcp.json` file references an environment variable that you haven't set. If a server's entry uses `${ROOMS_API_KEY}` and `ROOMS_API_KEY` is unset, the warning reads:

```plaintext
Missing environment variables: ROOMS_API_KEY
```

Set the variable to your API key in the shell before starting Claude Code.